Development, staging and production workspaces in one Claude Platform organization can each be given limits whose sum exceeds what the organization itself is allowed. Such a setup is possible, yet combined usage does not get to reach that sum. The rule at work is that organization-wide limits always apply, even when workspace limits add up to more.